Run is the most mature of three levels (Crawl, Walk, Run) in Anthropic's December 17, 2026 article "The path to an AI-native SDLC", the level where people set limits or policies. For the Design stage, Anthropic illustrated it with its own practice: for Claude Code, it said it now planned more in PRs and prototypes and less in design docs. Many internal users tried the prototypes, and the team acted on their feedback. A team can approve its own project security review if Claude rates the launch low risk.